**The key's organization and `GET /v1/organizations/academy/enrollments`**

`GET /v1/organizations/academy/enrollments` serves Claude Academy enrollments depending on which organization the Admin API key belongs to. When that organization isn't a Claude Enterprise organization, the reply is 400 `this endpoint is not supported for this organization type`. When the key is for a parent organization, the reply is 404. Both are avoided with a key created in claude.ai inside the Claude Enterprise organization whose enrollments you want to read.